**What a `FederationIssuer` records**

A `FederationIssuer` object in the Claude API records an external identity provider (IdP) that the organization trusts for the RFC 7523 jwt-bearer grant. The provider is an OIDC identity provider registered with the organization, and the object's `issuer_url` must match the JWT `iss` claim exactly. One such object can be read by its `fdis_...` ID through the Get Federation Issuer endpoint, which requires an OAuth access token with the `org:admin` scope and does not accept Admin API keys.